**Signing key for agent identity ended up somewhere public. Minimum steps?**

There are two, for self-hosted Claude Managed Agents deployments that use workload authorization grants (beta). First, apply right away every leak rule that comes with setting up your agent identity issuer. Where those rules speak of receivers, count your authorization servers among them. Second, have each authorization server revoke your agents' tokens. Revocation leaves a tail: a revoked token can work until it expires. Speed matters because the key signs the grants, which are the short-lived JWTs that your server trades for OAuth access tokens. Whoever holds the key can sign as any agent, and a leaked key works until every authorization server drops it.